# Reference: the import wizard in Claude Desktop on 3P and what limits it

Claude Desktop on 3P is the desktop app configured for a third-party inference provider. Once admins turn import on, its wizard opens from Settings > Import & export > "Import…" and can accept three kinds of data.

## claude.ai chats and projects

The user clicks "Sign in to claude.ai…", selects the work organization in the browser, and clicks "Authorize." Returning to the app, they click "Fetch export" and then "Continue." The copy starts when they click "Import" in the Review step. If a Duplicates step follows, each project gets either "Merge into existing" or "Keep separate."

## Local Cowork and Claude Code sessions

Before Review comes the Cowork & Code step, where the user sets how far back to include sessions already on the computer. The step can be skipped.

## A session export from another device

A session export is an unencrypted zip file of a user's Claude Desktop data. The wizard imports it when the two devices share an operating system and organization and both run 4.23118.0 or later.

## How organization settings narrow the options

| Situation | claude.ai history | Local sessions | Session export zip |
|---|---|---|---|
| Import limited with `allowedOrganizationUuids` under `claudeAiImport` (2.26454.0 or later) | Listed organizations, sign-in only; personal accounts refused | Off | Off |
| Import not limited | Available if member export is on | Available | Available under the conditions above |

A HIPAA-ready Claude Enterprise organization can't turn on member data export, so its users can't import claude.ai chats or projects. They can still bring in Cowork and Claude Code sessions from their own computer, as long as import isn't limited to specific organizations.